**Two cloud platforms with Anthropic as operator**

Claude Platform on AWS and Claude Models on Google Cloud (Anthropic managed) both offer Claude Managed Agents in beta, and on each of them Anthropic operates the service. Amazon Bedrock also offers it in beta, but with AWS as the operator. Each of the two Anthropic-operated platforms has its own guide describing what differs there, and some of those differences affect the choice between a cloud environment and a self-hosted sandbox.